The journey planner for a regional bus network answers riders through Amazon Bedrock. A pilot for depot staff runs on Microsoft Foundry, and both pass through an in-house gateway. The developer wants a single release that puts everything on Claude Opus 5.6.

Three platform steps come first, whichever Claude model the Messages API code uses today:

1. Confirm that each platform offers Claude Opus 5.6. Only then update the model ID (`claude-opus-5-6`), along with every SDK, framework, or gateway that has to recognize it. Here that includes the in-house gateway.
2. For the rider app on Amazon Bedrock, check the endpoint and the regional prefix.
3. For the pilot on Microsoft Foundry, create a deployment hosted on Anthropic.

These steps get traffic to the model, but they are not the whole migration. With only the model ID changed, requests that work today can return a 400 error on Claude Opus 5.6.